**Showing users how Claude reasoned, Python SDK**

*Our planning app runs on `claude-opus-5-6`, and I want a digest of the reasoning above the streamed answer. Is turning on thinking enough?*

You need one more key. Pass `thinking={"type": "adaptive", "display": "summarized"}` to the stream helper. Adaptive thinking lets Claude decide whether to think, and `display` controls what text the thinking deltas carry. Many models leave the summary out by default: `"omitted"`, which carries no text, is the default on Claude 4.7 and later models and Claude Mythos Preview.

```python
client = anthropic.Anthropic()

with client.messages.stream(
    model="claude-opus-5-6",
    max_tokens=20000,
    thinking={"type": "adaptive", "display": "summarized"},
    messages=[
        {
            "role": "user",
            "content": "Plan a no-downtime move of a 2 TB orders table.",
        }
    ],
) as stream:
    message = stream.get_final_message()
```